The Claude Code CLI can read the setup pages for the self-hosted Agent Proxy (public beta) and help you work through the steps. Two things stay with you: enter the Agent Proxy key and any passwords yourself, in your own terminal, and review each change before it runs. Your permission mode in the CLI determines which commands run without asking you first.